According to the datapack-builder skill in Anthropic's investment-banking plugin (financial-services repository), adding stock-based compensation back to EBITDA is the industry standard for private equity analysis. The skill treats it as a non-cash operating expense and asks that the treatment stay consistent across all periods in the data pack. A note is called for when the amount is unusually high or when it includes one-time grants.